**"Get access" as the fix for a 403 message read on AWS or Google Cloud**

The Safety Cases API's access setup, "Get access", lists the steps to verify when a message read returns a 403 error on Claude Platform on AWS or on Claude Models on Google Cloud (Anthropic managed). A message read is a request to read a flagged message. Check your setup against those steps one by one, covering all of them.